Hoping to surface a helpful error, the author of a grocery price-label writer on Azure Kubernetes Service wrote a parser for failed login responses from Anthropic. It keeps printing the same two words.

The response is opaque. When Workload Identity Federation rejects a Microsoft Entra token at `POST /v1/oauth/token`, the workload receives a `401` `authentication_error` with the message `Authentication failed`. A wrong issuer URL, an overlong token lifetime, a mismatched audience and a missing claim can each be behind it.

The deny reason is shown in the Claude Console, on the authentication history page:

`https://platform.claude.com/keys/workload-identity?tab=history`

The developer opens that page first and reads why the exchange was denied. Next comes decoding the Entra-issued token and comparing its claims with the registered federation issuer and the federation rule, the two records that define which tokens Anthropic accepts.